Amara, an engineering manager, remembers that her data team received its own Claude Code configuration in the spring. The admin report shows a creation date from months before that, and she asks whether the report is broken.

The date comes from the `created_at` field returned by `GET /v1/organizations/claude_code/managed_settings/rbac_groups`, an endpoint of the Claude Code Managed Settings API (beta, Claude Enterprise organizations only) that lists RBAC Groups, or role-based access control groups, with managed settings. This RFC 3339 timestamp records when the settings document that the group uses was first stored. It can therefore be earlier than the moment the group got its settings, as in Amara's case.

The value is also not fixed: if the group gets a different settings document, `created_at` changes. A report should label it as the document's storage time, not as the date the team was configured.